**For the manual review of our Claude eval, I was going to grab the first ten rows. Good enough?**

Take more cases, and choose them differently. The close read, tier 2 of a case-set audit, uses twenty to fifty cases. If your cases have tags, stratify the sample across `tags[0]`, the first tag, so that the draw is spread over its values. If `tags[0]` doesn't exist, draw uniformly at random. Then apply per-case checks to each sampled case. Two examples: would two independent domain experts, shown the same output, agree on pass versus fail? And does the case ship with at least one gold (reference) answer that actually passes the grader?